**The Claude model catalog on Microsoft Foundry**

Microsoft Foundry offers Claude under two hosting options, named for the infrastructure where inference runs: Hosted on Azure and Hosted on Anthropic. Each model has a default deployment name equal to its model ID.

Available under both options:

- Claude Opus 5.5, 5 and 4.8: `claude-opus-5-5`, `claude-opus-5`, `claude-opus-4-8`
- Claude Sonnet 5.6, 5.5 and 5: `claude-sonnet-5-6`, `claude-sonnet-5-5`, `claude-sonnet-5`
- Claude Haiku 5.5 and 4.5: `claude-haiku-5-5`, `claude-haiku-4-5`

Available only when hosted on Anthropic:

- Claude Fable 5.2, 5.1 and 5: `claude-fable-5-2`, `claude-fable-5-1`, `claude-fable-5`
- Claude Mythos 5.2, 5.1 and 5, each with limited availability: `claude-mythos-5-2`, `claude-mythos-5-1`, `claude-mythos-5`
- Claude Opus 5.6, 4.7, 4.6 and 4.5 (deprecated): `claude-opus-5-6`, `claude-opus-4-7`, `claude-opus-4-6`, `claude-opus-4-5`
- Claude Sonnet 4.6: `claude-sonnet-4-6`

Separately, Claude Mythos Preview is a research preview that invited customers can use on Foundry.

Context size is nearly uniform across these lists. A 1M-token context window is the rule on Foundry, with two exceptions at 200k tokens: Claude Haiku 4.5 and Claude Opus 4.5. The exceptions do not follow hosting, since Haiku 4.5 runs under both options and Opus 4.5 under one.

Lifecycle labels such as Deprecated and Retired come from Anthropic's model deprecations schedule, and the dates in it govern Foundry too. A model can carry a Foundry-specific date, in which case Anthropic's deprecation history states it.